`external_key_id` is the Admin API field for a customer-managed key when creating an Enterprise Frontier Safeguards (EFS) workspace on Claude Platform, and it is set only if you use a key. It accompanies `safeguards_storage` and `transcripts_storage`, which both take your bucket. Naming different buckets risks Transcripts (readable copies of prompts and responses) and Safety Cases not arriving.

| Field | Java | PHP | C#, Go |
| --- | --- | --- | --- |
| `safeguards_storage` | `safeguardsStorage` | `safeguardsStorage` | `SafeguardsStorage` |
| `transcripts_storage` | `transcriptsStorage` | `transcriptsStorage` | `TranscriptsStorage` |
| `external_key_id` | `externalKeyId` | `externalKeyID` | `ExternalKeyID` |